The top-level `code_execution` capability in the Claude Models API reports whether code that Claude runs in the code execution tool can call the request's other tools, as happens in programmatic tool calling. It is a separate check from `server_tools.code_execution`, which reports whether the model accepts at least one version of the code execution tool. Claude Haiku 4.5 shows the difference: `server_tools.code_execution.supported` is `true` for it, and `code_execution.supported` is `false`.